A developer at a pottery studio has a free weekend and wants Claude to book kiln slots for members. She has made chat requests before but never let a model trigger her own code, and large sample projects hide which lines matter.

Anthropic's "Build a tool-using agent" tutorial suits her. It builds a calendar-management agent in Python with `claude-opus-5-6` across five rings, and each ring is a complete program that adds exactly one concept to the one before. Ring 1 has one tool, `create_calendar_event`, one user message, one hardcoded call and one result. Rings 2 through 4 write the agentic loop by hand, with error handling arriving in Ring 4. Ring 5 replaces that loop with the SDK tool runner, `client.beta.messages.tool_runner()`, which sits in the beta namespace. Any ring can be copied into a fresh file and run without code from earlier rings.